A pizza shop's ordering assistant, built in Go, should let Claude browse the menu first and only gain a delivery scheduling tool once the basket is confirmed. At that point the menu-editing tool should disappear. Today the developer throws the loop away and starts a new one with a different tool list.

The Claude API Go SDK's tool runner (`BetaToolRunner`, the beta helper that automates the tool use loop) can change its tools in the middle of a run. `AddTools(tool)` makes a tool available and `RemoveTools(tool)` withdraws one:

```go
runner.AddTools(scheduleTool)
runner.RemoveTools(editBasketTool)
```

Here `runner` comes from `client.Beta.Messages.NewToolRunner`, and both tools are runner tools the developer defined. One condition applies to both methods: `anthropic.AnthropicBetaInlineTools2026_09_15` has to be put in `Betas`. With that beta set, a single runner carries the order from browsing to delivery.